Comparing versions of finance data is covered by two tool names, `compare_spreadsheet_versions` and `compare_table_versions`, in the Claude Marketplace listing of one plugin. The same tool list includes `apply_template` for templates, `clear_spreadsheet_range` for spreadsheet ranges, and `copy_or_move_block` for blocks. All five belong to Aleph, the financial planning and analysis (FP&A) plugin that works in Claude and Claude for Excel.